**Migration guide: replacing a homemade `browser` tool with the browser use toolset**

Suppose an application already defines its own tool named `browser` and wants to adopt the Claude API's browser use tool, an Anthropic-defined client toolset whose member tools (`navigate`, `read_page`, `left_click` and others) still run in the application's browser. Before Claude runs, the API validates the toolset entry and each member `tool_use` and `tool_result` block in the conversation, and anything malformed produces an `invalid_request_error`. These steps avoid it.

1. **Check the model.** A `model` without support for `browser_toolset_20260801` fails with the same error. Supported models include `claude-opus-5-6`, `claude-sonnet-5-6` and `claude-haiku-5-5`.

2. **Swap the definition.** Remove or rename the old tool, since another tool called `browser` can't sit beside the toolset. Declare the toolset once, because a second browser toolset entry is refused too.

```json
{ "type": "browser_toolset_20260801" }
```

3. **Leave the old options behind.** Client toolsets don't support a `name`, `strict: true`, `input_examples`, `defer_loading` placed on the entry itself, or a code execution caller listed in `allowed_callers`. Copying any of them onto the entry gets the request rejected.

4. **Audit the rest of the request.** Stop sending the `fine-grained-tool-streaming-2025-05-14` beta header. Remove any `tool_choice` of type `tool` that forced the old tool, because that type may name neither `browser` nor one of its members.

5. **Update the result builder.** Each `tool_result` that answers a member call must carry `"toolset_name": "browser"` with exactly that value. Add the field conditionally: a result for a call that wasn't a member call is invalid if it includes `toolset_name`.